**Q: Our CLAUDE.md has some old notes from months back. I figure leaving them is harmless, since extra info can't hurt Claude Code. Should I bother cleaning up?**

Yes, because outdated notes do cause harm. In Claude Code, a stale note in `CLAUDE.md` is worse than a missing one: it actively misdirects Claude. And since the file is prepended to every turn, the wrong guidance travels with each message you send.

The recommended routine is to read the whole file every few weeks and delete two kinds of entries: anything that is no longer true, and anything whose purpose you can't remember. Pruning also helps keep the file under roughly 200 lines, which is the suggested ceiling for `CLAUDE.md`.